**Q: I'm reviewing a pull request that enables fast mode in our Claude API service. What should I verify before approving?**

Fast mode is the `speed` field on a request. Confirm five things from its current documentation:

- what it speeds up
- how it is rate-limited
- what the price multiplier applies to
- what it can't be combined with
- whether fast and standard speed share cached prefixes

The last item affects your error handling. If the two speeds don't share cached prefixes, falling back to standard speed after a 429 rate-limit response also lands on a cold cache. The pull request should include a plan for 429s that accounts for this.